**Is GitHub required for Claude Tag project tracking?**

In general, no. A code connection, with GitHub as the example, is optional for tracking a project with Claude Tag in Slack. What it adds is the ability to check pull request and review state. The exception is chasing code approvals: if you want Claude to follow a pull request that is waiting on a reviewer until it closes, the channel needs the code connection. Run `@Claude what can you access from this channel?` to find out whether your channel has it, and have an admin add it if it doesn't.